Operators in a food-truck fleet want sales recaps that look alike from week to week, though one prefers no charts and another wants a different output format. The developer finds a fixed script too stiff and a paragraph of prose too loose.

An Agent Skill on Claude Platform handles this with medium freedom, which fits when a preferred pattern exists, some variation is acceptable and configuration affects behavior. The Skill hands Claude a Python template to customize:

````markdown
## Generate report

Use this template and customize as needed:

```python
def generate_report(data, format="markdown", include_charts=True):
    # Process data
    # Generate output in specified format
    # Optionally include visualizations
```
````

The placeholder comments set the pattern: process the data, produce output in the chosen format, and optionally add visualizations. The `format` parameter defaults to `"markdown"` and `include_charts` defaults to `True`, and these two carry each operator's preferences.